Setting up an environment on your own Claude Managed Agents server also means producing its environment key, the credential that the workers polling the server hold. Both are created from the command line, on Linux with an x86-64 or Arm processor or on macOS with Apple silicon. In self-hosted Claude Managed Agents, the program for this job is the admin CLI, `cma-server-admin`.